The statement with the Sid `AllowAnthropicCMEKCrypto` handles encryption in the AWS KMS key policy for Claude customer-managed encryption keys (CMEK). It allows Anthropic's IAM role two actions, on the condition that the encryption context matches the organization's UUID:

```json
{
  "Sid": "AllowAnthropicCMEKCrypto",
  "Effect": "Allow",
  "Principal": {
    "AWS": "arn:aws:iam::915198916910:role/anthropic-cmek-client-us"
  },
  "Action": ["kms:Encrypt", "kms:Decrypt"],
  "Resource": "*",
  "Condition": {
    "StringEquals": {
      "kms:EncryptionContext:anthropic:org_uuid": ["<ORGANIZATION_UUID>"]
    }
  }
}
```

Replace `<ORGANIZATION_UUID>` with the Anthropic organization ID. Verification fails if the `kms:EncryptionContext:anthropic:org_uuid` condition is taken out.